**Will Claude re-split the chunks my retriever returns?**

*Long-time RAG (retrieval-augmented generation) dev. My chunker is carefully tuned. If I pass its output to Claude with citations on, does it get chopped again?*

That depends on the document type you wrap it in. With the Claude API's citations feature, a RAG chunk placed in a plain text document is split into sentences, which lets Claude cite specific sentences inside the chunk. For that behavior, put each chunk into a plain text document. If your tuned boundaries should stay intact, place the chunks in one or more custom content documents, where the API does no further chunking. Custom content is also the route when you want additional splitting under your own rules, since the blocks you supply are used as they are.